**Worked example: one tool call from class to result in the Anthropic Java SDK**

Suppose a shop wants Claude to report where an order is. With the Anthropic Java SDK, the tool starts as an ordinary class carrying two annotations from `com.fasterxml.jackson.annotation`. `@JsonClassDescription` explains the tool itself, and `@JsonPropertyDescription` explains each public field, which becomes a parameter. A field may have an enum type.

```java
enum Detail { SHORT, FULL }

static class OrderStatus {
    public String state;
    public OrderStatus(String state) { this.state = state; }
}

@JsonClassDescription("Look up the shipping status of an order")
static class TrackOrder {
    @JsonPropertyDescription("The order number")
    public String orderNumber;

    @JsonPropertyDescription("How much detail to return")
    public Detail detail;

    public OrderStatus execute() { return new OrderStatus("shipped"); }
}
```

Registration happens on the beta `MessageCreateParams` builder from `com.anthropic.models.beta.messages`, and the call goes through `client.beta()`, which answers with a `BetaMessage`:

```java
BetaMessage response = client.beta().messages().create(
    MessageCreateParams.builder()
        .model(Model.CLAUDE_OPUS_5_6)
        .maxTokens(2048)
        .addTool(TrackOrder.class)
        .addUserMessage("Where is order 1042?")
        .build());
```

Any request for this tool arrives as a `BetaToolUseBlock`, a content block that names a tool and carries its JSON arguments. Its `name()` is `track_order`, because the SDK rewrites the simple class name from camel case into lowercase snake case. Calling `input(TrackOrder.class)` turns the arguments into a populated object, and `contentAsJson(Object)` packages the return value for Claude:

```java
TrackOrder tool = toolUseBlock.input(TrackOrder.class);
Object result = tool != null ? tool.execute() : new OrderStatus("unknown");

BetaContentBlockParam toolResult = BetaContentBlockParam.ofToolResult(
    BetaToolResultBlockParam.builder()
        .toolUseId(toolUseBlock.id())
        .contentAsJson(result)
        .build());
```

The `null` guard supplies a fallback object, and `toolUseId` ties the result to the call that produced it. Tool classes must be top-level or `static` nested classes, since Jackson Databind cannot instantiate non-static inner classes.